An administrator may roll out OpenTelemetry variables to every developer laptop, through a managed settings file or a shell profile, and still get no telemetry from some Claude Code sessions. The sessions this device-level setup misses are the ones that never run on those laptops. Cloud sessions run in cloud environments, and Claude Tag channel sessions are cloud sessions too, so configuration stored on user devices doesn't control what they export.